**Q: My manager will probably read only the top of the report. What goes into the opening part of a review from the brand-review skill in Anthropic's marketing plugin?**

A: The opening part is the Summary, and it holds three things. The brand-review skill, in the marketing plugin of Anthropic's knowledge-work-plugins repository, has Claude begin with an overall assessment of how well the content aligns with brand standards, or of its general quality. A 1-2 sentence summary of the content's biggest strengths comes next. The Summary ends with a 1-2 sentence summary of the most important improvements. Individual issues appear afterward, in the Detailed Findings table.